`GetMemoryStore` is the AWS IAM action that reads a Claude Managed Agents memory store on Claude Platform on AWS. It authorizes `GET /v1/memory_stores/{id}` and `GET` on the store's `/memories`, `/memories/{id}`, `/memory_versions` and `/memory_versions/{id}` routes. Four related actions cover one route each:

```text
CreateMemoryStore   POST   /v1/memory_stores
ListMemoryStores    GET    /v1/memory_stores
ArchiveMemoryStore  POST   /v1/memory_stores/{id}/archive
DeleteMemoryStore   DELETE /v1/memory_stores/{id}
```

Calls to any memory store route are Data events in AWS CloudTrail.